**Cleaning up saved report starting points**

Three admins at a hotel group each saved reusable starting points for Claude usage analyses. Lucía wants to remove the duplicates, but she fears losing the analyses built from them and would like a trail of what changed.

These starting points are Smart Reports templates, which organization admins manage and which reports can be started from. Deleting a template is permanent, but reports already started from it are kept, so her finished analyses survive the cleanup. The Compliance API logs each step: `claude_insights_report_template_created` when an admin saves a new template, `claude_insights_report_template_updated` when an admin saves changes to one, and `claude_insights_report_template_deleted` when an admin deletes one.

```http
GET /v1/compliance/activities?activity_types[]=claude_insights_report_template_created&activity_types[]=claude_insights_report_template_updated&activity_types[]=claude_insights_report_template_deleted
```